A museum audio-guide scripter builds each tour over a chain of requests. Request four comes back unfinished with nothing to resume from, but the developer's log still holds request two in full.

That log makes a retry possible under Resumable Messages, the Claude Platform beta (header `resumption-2026-10-08`) that resumes turns with a resumption token. The developer resends the earlier resuming request exactly with the token and content blocks it carried, then throws away every response that came after it.

Two limits apply. The earlier token has a lifetime, and once it expires this route is closed. Server tools can also execute a second time during the retry, so any server tool work done later in the discarded chain may be repeated.